**Q: Plugins in my app each contribute tools, and I merge the lists before calling Claude. What collisions should the merge step catch for computer and browser use?**

Check for these before sending the Messages API request, because each returns an `invalid_request_error`:

- The same client toolset appearing twice, such as two `browser_toolset_20260801` entries.
- A tool named `computer` in a request that has `computer_toolset_20260801`.
- A tool named `browser` in a request that has `browser_toolset_20260801`.

One of each toolset is fine:

```json
[
  { "type": "computer_toolset_20260801" },
  { "type": "browser_toolset_20260801" }
]
```

With both present, or with a plugin tool that shares a member tool's name like `screenshot`, route calls by `toolset_name` plus `name`.